**Q: Is there a separate beta header just for self-hosted sandboxes, or do they fall under the Managed Agents one? We're on AWS, if that matters.**

They fall under Claude Managed Agents, which is in beta and uses the header value `managed-agents-2026-04-01`. Self-hosted sandboxes, which run an agent's tool calls on infrastructure you control, are available in beta on three platforms: the Claude API, Claude Platform on AWS, and Claude Models on Google Cloud (Anthropic managed). So Claude Platform on AWS is included, with beta status like the other two. The Google Cloud option carries an extra condition: there you write your own worker, which calls the Environments Work endpoints.